**Getting `linked_billing_required` on calls where I leave out `billing_policy`. Why?**

That code comes back when Anthropic has limited your organization to billing customers. In Linked billing (beta, part of Claude Platform OAuth apps), an operator can normally pay for a request itself, either by omitting `billing_policy` or by setting its `bill_to` to `"self"`. An organization under this limit can't do either: the Claude API refuses both forms with `linked_billing_required`. Switching from the omitted form to an explicit `"self"` won't help. Such an organization must bill the customer, so name the linked customer's user profile in the `anthropic-user-profile-id` header, send the `user-profiles-billing-2026-10-01` beta header, and set `billing_policy` to `{"type": "billing_policy", "bill_to": "user_profile"}`.